Before opening a pull request, Hana asks Claude Code to look over her branch. She used to get tips about duplicated helpers and wasteful loops, but now she sees only defects, each with a label.

Claude Code 2.1.328 (November 19, 2026) changed `/code-review` on most models to report only bugs and CLAUDE.md violations. Cleanup advice belongs to a different command: `/simplify` handles reuse, simplification and efficiency cleanups. Hana runs both when she wants both kinds of feedback:

```
/code-review
/simplify
```

The labels come from the same release. On most models, `/code-review` marks each finding Important, Pre-existing or Nit. Each summary ends with a suggested fix. When the review turns up nothing, its list reads "Code review found no issues." The narrower scope and the labels apply to most models, not all of them.